**Overriding clicks, drags and pointer movement in the browser toolset**

Clicking, dragging and hovering are configured member by member in the Claude API browser tool family. Clicks use the keys `left_click`, `middle_click`, `right_click`, `double_click` and `triple_click`. Dragging and separate press or release actions use `left_click_drag`, `left_mouse_down` and `left_mouse_up`, while pointer movement uses `mouse_move` and `hover`. All ten keys belong in `configs`, the per-member override object of `browser_toolset_20260801` in the beta Messages endpoint (POST `/v1/messages`). None is required, and leaving one out means that member's defaults apply.